Priya manages a small interior design studio, and her week is crowded with client calls. When Claude suggests a time to speak with a new prospect, she needs that time to be free.

Under the lead-triage skill in Anthropic's Small Business plugin, Claude is told to fetch the owner's Calendar for the next two business days before proposing any slot. It should offer only windows with no existing events inside a ±15-minute buffer. The reason given is that proposing a time when the owner is already booked erodes trust immediately; the skill's bad example has Claude suggesting "Tuesday 2–2:30 PM" unchecked while the owner has a client call then.

If Priya's next two business days hold no free window, the skill has Claude say so and offer to look further out.